An album contains tracks, and each track is an object with its own fields. Modeling this for Claude's structured outputs (replies that conform to a JSON schema) in PHP takes two classes and a link between them:

```php
class Track implements StructuredOutputModel { use StructuredOutputModelTrait; public string $title; }

class Album implements StructuredOutputModel
{
    use StructuredOutputModelTrait;

    #[Constrained(itemClass: Track::class, minItems: 1)]
    public array $tracks;
}
```

The element class is a full `StructuredOutputModel` too. The link, in the Claude PHP SDK, is the `itemClass` argument of `#[Constrained]` on the array property.